**`allowed-tools` under a plugins-only hook policy in Claude Code**

`allowed-tools` on a skill is affected by a change in Claude Code 2.1.304. The change applies under a policy that allows hooks from plugins only. When a skill is used in the main conversation and that policy keeps its hooks out, the skill no longer gets its `allowed-tools`.